**The AI Catalog picker in the MCP Inspector**

The AI Catalog picker appears in the MCP Inspector web client (2.21.0 and later) when a Server Card import reads a catalog, a domain's list of cards. You choose one server from it. Each row shows **Listed by** and **Hosted by**, with an **Other domain** badge when the two differ. Entries describing the same remote URL are shown once. An entry whose card can't be fetched or validated stays in the list, disabled, with the reason. Nothing connects from the picker, and **Continue** only opens the next step.